Engineers at a mobile app company keep pasting the same reminder whenever they ask Claude for help in Slack: use the release branch naming scheme and link the ticket. Their team lead, Grace, wants the reminder set once.

Their channel uses a Claude Tag Bundle, a named set of access for Claude in a Slack channel or workspace. Update Bundle, `POST /v1/organizations/claude_tag/bundles/{bundle_id}` in the Claude API's beta Claude Tag organization API, takes `instructions`, an optional string or null. The text, up to 10,000 bytes (UTF-8), is added to the instructions of every session that can use the Bundle.

```json
{
  "instructions": "Use the release branch naming scheme and link the ticket."
}
```

Null or an empty string clears the instructions. Sessions that start after Grace's change use the new text; sessions already running keep what they started with.